**Code review: Claude Code timeouts for Amazon Bedrock behind a proxy that holds responses**

The team's proxy releases a response only when generation completes, and Claude Code turns keep ending with `API Error: No response from API`. The proposed change:

```bash
export API_TIMEOUT_MS=1200000
```

**Comment 1: incomplete for Bedrock.** On other providers this line would help, because the retry waits one second less than `API_TIMEOUT_MS` (just under 10 minutes by default) precisely to outlast such a proxy. Bedrock's retry copies the first attempt's deadline, which is why our error lists one duration. Raise both variables:

```bash
export API_TIMEOUT_MS=1200000
export CLAUDE_STREAM_FIRST_BYTE_TIMEOUT_MS=900000
```

**Comment 2: know the range.** The second variable applies when it is 1 or more. Claude Code clamps it to between 10 seconds and 30 minutes and adds one second per 32KB of request body. Raising it is also the remedy whenever first attempts time out and retries succeed. In Claude apps gateway sessions, setting it to `1` or more is what turns the first-byte deadline on, and releases before v2.1.307 ignored it there.

**Comment 3: `API_TIMEOUT_MS=0` was suggested.** Outside Bedrock, `0` makes the retry wait 10 minutes plus a second per 32KB, or the first attempt's wait when that is longer. That rule excludes Bedrock.

**Comment 4: leave `CLAUDE_CODE_DISABLE_NONSTREAMING_FALLBACK` alone.** When a bad stream event arrives before anything completes, Claude Code normally re-sends without streaming. With that fallback off, a dropped event ends the turn with `API Error: Content block not found`, a duplicate with `API Error: Content block already closed`, and a damaged one with `API Error: Stream event unreadable` or the parser's raw error.